Worksheets for a language school number in the hundreds, and the developer building a browse view assumed that the second batch of stored files would come from asking for page number 2. The Claude Files API list endpoint works differently: it uses cursor pagination, where each response supplies a marker for fetching the following page.

That marker is the response's `next_page` value. Sending it back as the `page` parameter of the next list request returns the next batch, and that response in turn carries its own `next_page` field. Each page holds 20 files by default and at most 1,000, set with `limit`.

In the Python SDK, this call returns only the first page:

```python
client = anthropic.Anthropic()
files = client.files.list()
```

The SDK provides auto-pagination helpers for the remaining pages, so the browse view doesn't have to pass cursors by hand.